**We'd like our identity provider to decide which agents may call an MCP server. Where do I find the integration steps?**

You get them through the access request. Using an identity provider to control which agents receive access through workload authorization grants is in beta, and the way to obtain integration details is to mention your provider when you request access at https://claude.com/form/workload-authorization-grants.

Workload authorization grants themselves are also a beta feature of Claude Managed Agents, available by request for your organization. They let an agent access an MCP server under its own identity, through a `wag` credential in a vault, with no token or secret for you to store.